**Q: Three teams, three languages. What's the work poller called in each Claude SDK for self-hosted Managed Agents?**

The mid-level poller yields work items from a self-hosted environment's queue so that your orchestrator can launch a container per session. Its entry point differs by language:

- **Python:** `client.beta.environments.work.poller(...)`, a method reached from the client.
- **TypeScript:** `new WorkPoller({client, environmentId, environmentKey, autoStop})`, imported from `@anthropic-ai/sdk/helpers/beta/environments`.
- **Go:** `environments.NewWorkPoller(ctx, client, environments.WorkPollerOptions{...})`.

All three take the environment's ID and its environment key, which you generate in the Console on the environment page. That key belongs in the orchestrator only. It grants access to every session in the environment, so it stays out of the containers you launch.